**Q: Writing the `web_fetch` config for a Claude Managed Agents agent by hand. Do the options nest under some `settings` object, and is it `type` or `name` that identifies the tool?**

The entry is flat, and it states the tool in both fields. Inside the `configs` array of `agent_toolset_20260401`, give `type` and `name` the same value, set `enabled`, and place the options right beside them:

```json
{
  "type": "agent_toolset_20260401",
  "default_config": { "permission_policy": { "type": "auto" } },
  "configs": [
    {
      "type": "web_fetch",
      "name": "web_fetch",
      "enabled": true,
      "blocked_domains": ["ads.example.com"],
      "max_content_tokens": 50000
    }
  ]
}
```

Here `default_config` makes `auto` the toolset's permission policy, `blocked_domains` names a host the tool cannot reach, and `max_content_tokens` caps fetched text. A `web_search` entry follows the same pattern with its own settings. Keep `allowed_domains` and `blocked_domains` off the same entry.